**What built-in roles do I get for Claude Models on Google Cloud (Anthropic managed), and at what level do I assign them?**

There are three predefined IAM roles, and you grant each of them on the Google Cloud project:

| Role ID | Display name |
| --- | --- |
| `roles/claude.viewer` | Claude Viewer |
| `roles/claude.user` | Claude User |
| `roles/claude.admin` | Claude Admin |

Each role builds on the one above it. Claude Viewer can only read workspace resources. Claude User can also create and change them, which covers sending messages. Claude Admin adds the permissions that are checked on your Anthropic organization. Since the grant sits on the project, a role applies to every workspace in that project.